For sample code that uses the Zoom Video SDK on Linux, the repository to open is github.com/zoom/videosdk-linux-raw-recording-sample. For API details, the reference lives at marketplacefront.zoom.us/sdk/custom/linux/, and Zoom's official documentation for the Linux SDK is at developers.zoom.us/docs/video-sdk/linux/. These three addresses are the ones given by the Zoom plugin for Claude, from Anthropic's knowledge-work-plugins repository, in its skill named `video-sdk/linux`.